**Prompt-free scratch space for a Claude Code background session**

Every background session in Claude Code has a place where Claude's `Write` and `Edit` calls go through without asking for permission. Files there last only as long as the session exists, because deleting the session removes the whole directory. This per-session scratch space, part of the research-preview agent view feature, is the `tmp/` folder inside the session's job directory: `~/.claude/jobs/<id>/tmp/` under the default config directory.